An ipSAE interface confidence of 0.89 on fast ESMFold2 and 0.89 again on full ESMFold2 marks the scale entry in Binder Gauntlet's back-test table, which is barstar with its natural partner barnase (PDB 1BRS). Barnase has no alignment, which had two consequences: full ESMFold2 had to be run in single-sequence mode, and Protenix was left out for this pair, so the entry has no three-program mean.